**I'm writing typed wrappers around the federation rules calls in the Anthropic TypeScript SDK. Which methods exist, and what does each one return?**

The beta resource `client.beta.organization.federation.rules` has five methods of its own. Four of them return a `BetaFederationRule`:

- `create({ ...params })`: POST /v1/organizations/federation_rules
- `retrieve(federationRuleID, { ...params })`: GET /v1/organizations/federation_rules/{federation_rule_id}
- `update(federationRuleID, { ...params })`: POST /v1/organizations/federation_rules/{federation_rule_id}
- `archive(federationRuleID, { ...params })`: POST /v1/organizations/federation_rules/{federation_rule_id}/archive

The fifth is the odd one out for your types. `list({ ...params })` sends GET /v1/organizations/federation_rules and returns a `BetaFederationRulesPageCursor`.

For the wrapper signatures, note that `create` and `list` take only a params object, while `retrieve`, `update` and `archive` take the rule ID first.

```ts
const rule = await client.beta.organization.federation.rules.retrieve(federationRuleID, { ...params });
```